**Skipped runs caused by sleep**

If your computer is asleep when a Claude Code Desktop local scheduled task comes due, the run is skipped. These tasks need two conditions together, a running desktop app and an awake machine. A shut laptop lid means sleep regardless of settings, but sleep from inactivity can be prevented. Open **Settings > This computer > System** or **Settings > Desktop app** and turn on **Keep computer awake**.